**Q: How long is the operational part of a protocol from the clinical-trial-protocol skill, and what does it open with?**

Anthropic's clinical-trial-protocol skill, in the anthropics/healthcare GitHub repository, tells Claude to write protocol Section 10 at about 400 lines. That part is titled "Supporting Documentation and Operational Considerations," and its instructions are in the step file `04-protocol-operations.md`.

The first three subsections each have a line target:

- 10.1 Informed Consent Process: 50 lines
- 10.2 Study Discontinuation and Closure: 50 lines
- 10.3 Confidentiality and Privacy: 40 lines

The skill's README describes its output as a preliminary protocol that does not constitute official FDA or IRB (institutional review board) determination or approval.